**Q: A new rule just landed and it's hundreds of pages. Can Claude help me work out what it means for our company?**

Yes, this is a job for Claude Cowork. Give Claude the regulation together with your company's product descriptions and current policies, and ask for a compliance brief, also called an applicability brief. Claude reads the rule against those documents and drafts a brief covering three things: what changed from the prior rule, which provisions apply to you, and what you need to do by when.

Because the comparison is against your own documents, the brief discusses your products by name and doesn't summarize the regulation in the abstract. Treat the result as a draft and review the applicability calls.